Ask of each tool what would break if its input violated the schema. A tool that updates warehouse stock counts might cause real problems, while a simple keyword search might not. When a Claude API request with many tools returns `Schema is too complex for compilation.`, start by leaving the simpler tools to Claude's natural adherence and keeping only the critical ones strict. Separate requests or subagents can also share a large set of tools marked `strict: true`.